**CLI sign-in, Workload Identity Federation, App Attest, and API keys**

CLI sign-in, Workload Identity Federation, App Attest, and API keys are four ways to authenticate with Claude Platform. Of these, App Attest serves iOS and macOS apps: each genuine installation receives a short-lived token that bills usage to a workspace, so no API key ships in the app. Its tokens can only send messages and count tokens, and they identify the app rather than the person using it. App Attest requires a physical device with a Secure Enclave, requests to `api.anthropic.com`, and the beta Claude for Foundation Models Swift package, which needs the OS 27 betas and whose APIs might change.